**Navigation and screenshots each have a result type, but I can't find one for clicking. What am I missing?**

Nothing: the click member returns no value. In a driver for Claude's browser use tool, written on the beta `BetaAbstractBrowserToolset20260801` class in the Anthropic Python or TypeScript SDK, `left_click` receives a `BetaBrowserLeftClickInput` with `target` and `tab_id`. It performs the click and returns nothing. The return annotation is `None` in Python and `Promise<void>` in TypeScript. Claude then reads "Clicked." as the result of the call.

```python
def left_click(
    self, context: BetaToolsetCallContext, input: BetaBrowserLeftClickInput
) -> None:
    # self.backend wraps your browser automation library
    self.backend.click(input.target, input.tab_id)
```